Over a year, Ingrid has collected several copies of one formatting plugin: one installed from a catalog, one in a skills folder, one synced from her claude.ai account. She can't tell which her terminal is using.

When enabled plugins from different origins share a manifest name, Claude Code picks the one to load in a terminal session by this order, highest first:

1. A plugin whose id appears in managed settings `enabledPlugins`
2. An enabled `--plugin-dir`, `--plugin-url`, or `CLAUDE_CODE_PLUGIN_DIRS` plugin
3. An installed marketplace plugin
4. A skills-directory plugin, under `~/.claude/skills/` or `.claude/skills/`
5. A plugin synced from claude.ai

Managed settings are those set by an organization. Ingrid has no managed entry and passes no plugin flags or variable, so her marketplace install loads. The skills-directory copy and the synced copy are reported as not loaded.